**Q: Designing a loading state for a new app. I planned to let the summarized reasoning trickle in as the "progress bar." Good idea with Sonnet 5.6 or Opus 5.6?**

Not on those two models. On Claude Opus 5.6 and Claude Sonnet 5.6, both launched December 21, 2026, thinking summaries arrive after the reasoning ends. They can't show progress during the reasoning, so Anthropic advised apps that display summaries live to add another progress indicator.

One candidate is thinking titles, released in beta the same day for Claude 4 and later models. They are short status lines about what Claude is working on while it thinks, and they come in place of the summary. To use them, send a streaming request with `thinking.display` set to `"titles"` and the `thinking-display-titles-2026-12-01` beta header.